**A 200-word application answer should use nearly all 200 words**

When someone asks Claude Opus 5.6 for a 200-word answer to an application question, or for an edit of their own draft, the model is told to finish just below the maximum and not at about 70% of it. That 200-word cap applies to the one reply it came with. Had the user set it for the entire conversation, it would last until they asked for something longer. Both rules come from Anthropic's sample word-limit system prompt text, which is intended for strict limits only.